How the hints attached to tools can help make agentic systems safe and usable is an open subject in the Model Context Protocol (MCP) community. Those hints are called tool annotations, and examples include `idempotentHint` and `openWorldHint`. The community body formed to study their role across the whole MCP ecosystem is the Tool Annotations Interest Group. Its group type is Interest Group, and its initial charter carries the date 2026-04-20.